**A confirmation handler has three event types to watch**

Checking only custom tool calls for pending reviews misses some. Confirmation can be requested on `agent.mcp_tool_use` and `agent.tool_use` events as well as on `agent.custom_tool_use` when a Claude Managed Agents (beta) session uses async tools, the mode that lets the agent continue during open calls. Each such call is answered with `user.tool_confirmation` after review, and stream reading must not pause while that happens. The marker is the value `ask` in `evaluated_permission`, which C# and Go name `EvaluatedPermission` and which Java and PHP name `evaluatedPermission`.